Who operates the proxy for a Claude Tag session depends on where the session's environment is hosted. For Anthropic-hosted environments, Anthropic runs Agent Proxy, which adds credentials to outbound requests. For a self-hosted environment, the outbound traffic of sessions can be carried by a different proxy, one that you operate in your own network. That second proxy is the self-hosted Agent Proxy.